An organization admin at a mental health journaling service is ready to accept Anthropic's Business Associate Agreement (BAA) in the Claude Console, but is stuck on the Data privacy page. Whom to ask depends on the state of the **HIPAA compliance** card, which enables HIPAA readiness for the Claude API.

* **The card shows, but Enable is disabled.** Contact Anthropic support (`https://support.claude.com`) or the account team.
* **The card is hidden because the company confirmed that the organization doesn't process protected health information (PHI).** Use a separate organization for workloads that process PHI.
* **The card is missing for another reason.** Contact the Anthropic sales team (`https://claude.com/contact-sales`). Anthropic executes the BAA and enables HIPAA readiness for the organization.

This admin sees a disabled **Enable** button, so support or the account team is the right contact.